**Q: Is ZDR attached to the account or to the organization? Trying to work out what happens as we add more orgs next quarter.**

It is attached to the organization. Anthropic enables zero data retention (ZDR), the arrangement that keeps prompts and responses from being stored at rest after the response is returned (outside legal compliance and combating misuse), one organization at a time.

An organization created later under the same account doesn't inherit ZDR from an existing one. If you add three organizations next quarter and want ZDR on all three, your Anthropic account team has to enable it separately for each. To confirm whether a given organization has a Legacy ZDR arrangement, check your contract terms or ask your account representative.